The SDK integration for provisioned throughput on Google Cloud was seamless for Palo Alto Networks, according to Gunjan Patel, its Director of Engineering. Describing the deployment of Claude, he said: "We just changed the endpoint and it just worked." The company's Claude Platform case study calls this seamless SDK integration crucial for deployment and lists it among the advantages of using Google Cloud.